A single purchase order worth more than $25k is not routed to the channel in the StockPilot workshop. The same holds when the agent departs from the scored supplier or when a new supplier is under consideration. In each of these three cases the message goes to the purchasing lead, delivered as a DM or an email. The rule is a row in the who-gets-what routing table of the notify-templates skill.